Section S3, titled "Office management and landscape," is part of the solo path in the `/cold-start-interview` skill of the litigation-legal plugin, which lives in Anthropic's claude-for-legal repository. It asks a solo practitioner about seven topics: statute of limitations tracking, case management software, document storage, frequent fora (the courts the lawyer actually appears in), frequent adverse parties or counsel, the bench of co-counsel and referral attorneys, and conflicts clearance. Claude is told to skip any of these questions when earlier context already makes the answer obvious.